**`components` in a Plugin version**

`components` is an array in the Create Plugin Version response (`POST /v1/organizations/plugins/{plugin_id}/versions`) that lists what the version contains. It is null when the contents were not enumerated. An example entry holds `description`, `name`, and `type`:

```json
"components": [
  {
    "description": "description",
    "name": "review-pr",
    "type": "skill"
  }
]
```

The endpoint is in the Plugins API, which is available to Claude Enterprise organizations only. Claude Platform (Claude Console) organizations and organizations with HIPAA readiness enabled are not eligible.